Four hundred equipment manuals sit in a folder, and an agricultural machinery dealer wants a maintenance-interval table built from all of them. The developer has begun writing a job queue: first extract, then cross-check, then merge, with his own code launching an agent for every batch.

Work of this size, meaning hundreds of documents or many sources, is what dynamic workflows in Claude Managed Agents are for. With the feature enabled, the agent runs many agents in phases as a background workflow run, and the agent writes the workflow itself. Enable it on the agent config:

```
multiagent: {type: "multiagent_20261001", workflows: {type: "enabled"}}
```

The agent's system prompt also carries a line saying when to start a run. The usual order still applies: create the agent once with `POST /v1/agents`, store its ID, and call `POST /v1/sessions` for each job.